`ZoomCobrowseSDK` is the global through which the customer support page reaches the Zoom Cobrowse SDK in the Zoom plugin's co-browsing guide (anthropics/knowledge-work-plugins). A loader snippet in the head of `support.html` defines that global and injects a script element into the page. The script's address contains the developer's SDK key, held in the constant `ZOOM_SDK_KEY`, and ends in `js/2.13.2`. Inside the snippet, the helper `loadJs` creates the script element for the given URL.

```javascript
const ZOOM_SDK_KEY = 'YOUR_SDK_KEY';
// inside the loader snippet:
loadJs(`https://us01-zcb.zoom.us/static/resource/sdk/${ZOOM_SDK_KEY}/js/2.13.2`);
```